A veterinary clinic's scheduling assistant has two separate failure paths. If the calendar service crashes, the chat shows an apology and ends. If Claude requests a booking without a required date, the code silently ignores the request.

In Claude API tool use, one mechanism reports both kinds of failure. A `tool_result` block answers a `tool_use` block (Claude's request to run a tool), and `"is_error": true` marks it as a failure. It applies when the client tool throws an error during execution, and also when the developer's code finds the call itself invalid. For the missing date:

```json
{
  "role": "user",
  "content": [{
    "type": "tool_result",
    "tool_use_id": "toolu_01A09q90qw90lq917835lq9",
    "content": "Invalid call: required parameter 'date' is missing",
    "is_error": true
  }]
}
```

Claude can then repeat the call with corrections. For the calendar crash, the block has the same shape, with the error message as `content`.